**Our server's Claude Code managed settings never mention the sandbox, so they can't be why Claude Desktop says our sandbox policy "isn't fully applied" over SSH. Right?**

They can be. That message in a Claude Desktop SSH session has the `reason` `overridden`, and one cause is that Claude Code managed settings on the host replace your organization's policy, even when they say nothing about the sandbox. The same status appears when those settings turn the sandbox off or loosen it. If you set `sshHostSandboxUnavailable` to `refuse`, entries in `sandbox.excludedCommands` are a cause as well. One exception: in Claude Desktop 20.24353.0 or later, a host whose managed settings turn the sandbox off shows no sandbox message, although your collector still receives `overridden`.